Resending the original request as it was can redeem a Claude fallback credit token (beta), provided no server or MCP tools ran before the refusal. This holds even when the refusal's `stop_details` flag for the retry form is `true`. On certain cloud platforms a token may arrive while that flag is missing entirely, so its absence doesn't mean there is nothing to redeem. The flag is `fallback_has_prefill_claim`.